A routine in Claude Tag, which is Claude working inside a team's Slack channels, is work that starts without anyone typing a request. Its trigger can be a schedule, a channel watch, or a repository event. The session it starts runs the same loop as a task that someone hands over with `@Claude`, and it uses the channel's connections. A weekly digest or a watcher set up as a routine therefore has the same access a typed request in that channel would have. By comparison, a tagged task runs in its thread's session, and the sandbox is released once the work finishes.